`${CLAUDE_PLUGIN_ROOT}` and `${CLAUDE_PLUGIN_DATA}` are the two plugin path placeholders for Claude Code hooks, and they point at different places. `${CLAUDE_PLUGIN_ROOT}` is the plugin's installation directory, meant for scripts bundled with the plugin, such as `${CLAUDE_PLUGIN_ROOT}/scripts/format.sh`. `${CLAUDE_PLUGIN_DATA}` is the plugin's persistent data directory, meant for dependencies and state that should survive plugin updates. Both work regardless of the working directory when the hook runs.